**Just enabled spell check in Claude Code. I typed a misspelled word, sat there, and got no underline. Broken?**

Probably not. Claude Code leaves the word you're still typing alone until you move past it. With spell checking on, it underlines words in the prompt input that your checker's dictionary doesn't know, and it does so when you pause typing. The checker is the aspell, hunspell, or ispell program on your `PATH`.

The proper test is to type a misspelled word followed by a space. An underline under that word confirms spell checking is on. If nothing appears, Claude Code may be unable to keep a checker running, for example because none is installed.